**Fixes for `Resumed sessions need Amazon Bedrock's own address, which isn't set on the host.`**

The Claude Desktop SSH resume error `Resumed sessions need Amazon Bedrock's own address, which isn't set on the host.` has a fix for each cause. If the launcher that starts Claude Code on the host points requests at a proxy or gateway, have it send resumed sessions to Amazon Bedrock's own address. If `AWS_ENDPOINT_URL`, `AWS_ENDPOINT_URL_BEDROCK`, or `AWS_ENDPOINT_URL_BEDROCK_RUNTIME` in the SSH user's environment on the host isn't an Amazon Bedrock endpoint, unset that variable.